**How `anthropic_beta_environment` gets its beta headers**

`anthropic_beta_environment`, like each Anthropic Terraform provider type with `beta_` in its name, calls a beta API. Any beta header that every call to that API needs is sent by the provider itself, with nothing to add in your configuration. A further header is your job. One that only a single argument requires, for example, goes out when you list it in the type's `betas` argument. That route exists only if the type has a `betas` argument.